**Output of `claude plugin marketplace remove`**

Running this Claude Code command removes the marketplace from every settings scope:

```bash
claude plugin marketplace remove your-marketplace
```

It prints `Successfully removed marketplace: your-marketplace`. If plugins were uninstalled along with the marketplace, they are listed under a line such as `Also uninstalled 2 plugins from this marketplace:`. Getting one of them back takes two steps: add the marketplace again, then reinstall the plugin. Success lines from `claude plugin` commands omit the word `Successfully` in a terminal and keep it when stdout or stderr isn't a terminal.